Each quarter Elias checks forty route handlers for missing login checks, asking Claude Code about them one at a time. He wants one repeatable command.

A workflow in a Claude Code plugin fits. The `workflows/` folder holds `.js` files, each with a `meta` block followed by a JavaScript body that orchestrates several subagents, which are separate assistants with their own context windows:

```javascript
export const meta = {
  name: 'audit-routes',
  description: 'Audit every route handler for missing auth checks',
}

const found = await agent('List every .ts file under src/routes/.', {
  schema: { type: 'object', required: ['files'], properties: { files: { type: 'array', items: { type: 'string' } } } },
})

const audits = await pipeline(found.files, file =>
  agent(`Audit ${file} for missing authentication checks.`, { label: file }),
)

return audits.filter(Boolean)
```

The first `agent()` call lists the files, and `pipeline()` runs an auditing `agent()` for each one. In `my-plugin`, Elias runs this workflow as `/my-plugin:audit-routes`.